**I figured every deployment run, however it's launched, sends started and finished webhooks. True?**

Only scheduled runs do. Manual runs of a Claude Managed Agents deployment emit no `deployment_run` events.

For a scheduled run there are three event types (webhooks are in beta). `deployment_run.started` marks the start. `deployment_run.succeeded` means the run created its session, and `deployment_run.failed` means it did not create one. "Finished" is therefore the wrong reading: these outcomes concern session creation, and they say nothing about how the session's work turns out.

Pairing events is simple, because the succeeded or failed event carries the same `data.id`, the run ID, as that run's `deployment_run.started` event.